**Design note: rejecting wrong project keys in Claude Code**

**Goal.** An MCP server called `issue-tracker` asks the user for a `project_key` through an elicitation, a request for user input. In this repository only `DOCS` is valid, so any other accepted answer should be stopped by an `ElicitationResult` hook before it reaches the server.

**Hook type.** Claude Code has five hook types (`command`, `http`, `mcp_tool`, `prompt`, and `agent`), and events differ in which they support. A `prompt` hook would let an LLM evaluate whether to allow or block, and an `agent` hook would spawn an agentic verifier with tool access. Neither is available here. `ElicitationResult` is one of twenty events limited to `command`, `http`, and `mcp_tool` hooks. The other nineteen are `Elicitation`, `ConfigChange`, `CwdChanged`, `DirectoryAdded`, `FileChanged`, `InstructionsLoaded`, `Interrupt`, `MessageDisplay`, `Notification`, `PreCompact`, `PostCompact`, `PreModelSwitch`, `PostModelSwitch`, `PreSkillShellCommand`, `SessionEnd`, `StopFailure`, `SubagentStart`, `WorktreeCreate`, and `WorktreeRemove`. A command hook suits a string comparison.

**Action.** The candidates are `cancel` and `decline`. With `"action": "cancel"`, the server receives `cancel`, but `decline` is the action to return for withholding submitted values. With `"action": "decline"`, the server receives `decline` without the user's values. Since the wrong key should not reach the tracker, the design uses `decline`.

**Implementation.**

```bash
#!/bin/bash
input=$(cat)
action=$(jq -r '.action' <<<"$input")
key=$(jq -r '.content.project_key // ""' <<<"$input")

if [ "$action" = "accept" ] && [ -n "$key" ] && [ "$key" != "DOCS" ]; then
  jq -n '{hookSpecificOutput: {hookEventName: "ElicitationResult", action: "decline"}}'
fi
```

Any other response produces no output with exit code 0 and passes through unchanged.